# Comparison sheet: the Java SDK beside other `bedrock-mantle` clients

Claude in Amazon Bedrock exposes the Messages API on the `bedrock-mantle` endpoint. Developers who come to Java from another SDK language meet a different setup pattern.

**Other languages construct a Bedrock client with a region.**

- TypeScript imports `AnthropicBedrockMantle` from `@anthropic-ai/bedrock-sdk`, creates `new AnthropicBedrockMantle({ awsRegion: "us-east-1" })`, and awaits `client.messages.create`.
- C# uses the `Anthropic.Bedrock` namespace, creates `new AnthropicBedrockMantleClient(new() { AwsRegion = "us-east-1" })`, and calls `client.Messages.Create`.
- Go calls `bedrock.NewMantleClient(context.Background(), bedrock.MantleClientConfig{AWSRegion: "us-east-1"})`, receives a client plus an error, and calls `client.Messages.New`.

**Java plugs a backend into a client builder.**

```java
AnthropicClient client = AnthropicOkHttpClient.builder()
    .backend(BedrockMantleBackend.fromEnv())
    .build();

Message message = client.messages().create(
    MessageCreateParams.builder()
        .model("anthropic.claude-opus-5-5")
        .maxTokens(1024)
        .addUserMessage("Hello, Claude")
        .build()
);
```

Without a call to `BedrockMantleBackend.fromEnv()`, the Java SDK does not read the environment. With it, the region comes from the default AWS Region provider chain, whose sources also include the AWS config file and EC2 instance metadata.

**Java needs two artifacts.** Either Gradle or Maven works. The Gradle form is:

```kotlin
implementation("com.anthropic:anthropic-java:3.27.0")
implementation("com.anthropic:anthropic-java-bedrock:3.27.0")
```

Three other languages also install a pair of dependencies. PHP does it in one command, `composer require anthropic-ai/sdk aws/aws-sdk-php`. Ruby runs `bundle add anthropic` and `bundle add aws-sdk-core`. Rust enables a feature with `cargo add anthropic --features bedrock` and adds `cargo add tokio --features macros,rt-multi-thread`.